**Per-message effort**

Per-message effort is the feature to use for changing Claude Sonnet 5.6's effort level in the middle of a conversation. The model has five effort levels, with `medium` as the default, and a Messages API request sets one through `output_config.effort`. When a conversation already in progress needs a different level, per-message effort makes the change. The feature is in beta on supported platforms.